# How to Build a Gateway That Leaves Claude's Thinking Intact

An internal gateway that sits between applications and the Claude API often parses streams and stores history. On models with preserved thinking, each `thinking` block carries a `signature` that the API checks against the conversation and the previous thinking block on replay, so the gateway must not disturb either.

**1. Capture the whole stream.** A hand-rolled parser that loses the `signature_delta` leads to a chain-check failure, `predecessor_missing` or `predecessor_reordered`.

**2. Pass every block through.** The same failures come from serializers that discard block types they don't recognize, skip empty `thinking` blocks, or filter on `type == "thinking"`. Watch for omit-empty settings as well: a block that survives but loses its empty `thinking` field gets a 400 instead. A missing block shows in the diagnosis header as `kind=predecessor_missing; pattern=not_applicable`.

**3. Store wire JSON.** Save the JSON that crossed the wire and send that again. Rebuilding messages from the gateway's own model can shift interior whitespace, number formatting or keys, or trim text, and the API diagnoses that as `reserialized` (`blocks_modified`).

**4. Leave thinking text alone.** Shortening, summarizing or re-wrapping it in storage produces `thinking_modified`, a separate 400 that says "cannot be modified".

**5. Key sessions carefully.** A multiplexed store that serves one conversation's block to another is reported as `foreign_prefix` (kind `unrelated`) when the conversation is long. On a short conversation the same bug looks like an ordinary `multiple` / `system_and_tools_changed`.

To verify steps 1 to 4, run the request-comparison script `prefix_diff.py` on consecutive requests. A lost block prints `! messages[i] re-sent with a different set of thinking blocks`, and a lossy round trip prints many `changed at char N` lines. Step 5 has no pair diff, since the block belongs to a different conversation.